A junior developer named Tomasz is writing a small wrapper function for his team's internal tooling. It should report on one automated identity inside one workspace, and he isn't sure which arguments the function has to collect.

The Claude API's Get Service Account Workspace Member endpoint keeps the inputs small. Two string path parameters go into the URL: `workspace_id`, the ID of the workspace, and `service_account_id`, the ID of the service account.

```
GET /v1/organizations/workspaces/{workspace_id}/service_accounts/{service_account_id}
```

Beyond those two, the endpoint accepts an `anthropic-version` header, a string that is optional. Tomasz's function therefore takes the two IDs, places them in the path, and may add the version header. It also has to send an OAuth access token with the `org:admin` scope, since Admin API keys are not accepted here.